The exposure reaches beyond the developer's own project: an unrelated service account anywhere on Google Cloud could receive a federated Anthropic token. This happens in Workload Identity Federation (WIF), the mechanism that swaps Google-signed identity tokens for short-lived Claude API access tokens, when the federation rule matches subjects loosely. Google identifies each service account by an opaque number in the `sub` claim, and because that number has no stable prefix, a wildcard pattern can catch accounts from any project. The setting responsible is a `subject_prefix` with a trailing `*`, and Google-token rules should never use `subject_prefix` at all.